An on-call reliability engineer sees his team's release count climbing each week and worries about what each extra release could break. He asks a colleague how a company that ships constantly thinks about the danger.

His colleague points to Spotify. In the Office Hours interview with Anthropic's Boris Cherny, Niklas Gustavsson, Spotify's Chief Architect and VP of Engineering, said the company made something like 4,500 production deployments every day. A production deployment is a release of software to the live system.

Gustavsson treated the number as a risk to be managed: "So there's a lot of opportunities for things to go wrong." His conclusion was that Spotify needs good practices to make sure everything shipped into production has the quality it wants. He agreed with Cherny that going faster means investing even more in reliability.